With no active login and no `idp_hint=claude` in Claude's saved request, your connector's authorization server shows its login page. From there, the Claude button triggers your sign-in request, while another login method skips ahead to the permission screen. Two cases take priority over that fallback. An existing login jumps to the permission screen unless you treat the person as logged out. After that, the hint means an immediate sign-in request or your optional Continue with Claude page. Picking the first match is the "Choose what happens first" step of sign-up with Claude (beta).